An eval runner used with the single-agent-loop-kit must meet requirements set in the skill's Baseline step. It calls the app's real entry point, so that routing, retries and context assembly all get exercised. For every task it records the pass or score, wall-clock latency, input and output tokens, the number of model calls, and which agents ran. That last item is the `by_agent` field, which the kit's chain check depends on.